A ticket in a project management tool like Linear or Jira describes a feature or fix that someone has requested. Factory offers an AI system that can pick up such a ticket, do the work and open a pull request containing the implementation. That system, described in Anthropic's case study on Factory's use of Claude, is called the Code Droid.